**Handling `advisor_tool_result` in Python**

`advisor_tool_result` is the only block type that the Claude API's advisor tool (beta) answers with, whichever model advises. Its `content` is a discriminated union, meaning that the object's own `type` determines its fields: `advisor_result` has `text` and `stop_reason`, `advisor_redacted_result` has `encrypted_content` and `stop_reason`, and `advisor_tool_result_error` has `error_code`. The branch therefore belongs one level below the block:

```python
for block in response.content:
    if block.type == "advisor_tool_result":
        payload = block.content
        if payload.type == "advisor_result":
            print(payload.text)
        elif payload.type == "advisor_redacted_result":
            print("encrypted advice", payload.stop_reason)
        elif payload.type == "advisor_tool_result_error":
            print("failed", payload.error_code)
```